`NOT CONNECTED` is one of the statuses a `source-extract` subagent can return in `/pre-meeting`, the meeting-prep skill of Anthropic's Claude for Financial Advisors plugin. Each such subagent reads one system, such as a CRM, for one household. The skill assigns this return to its Connector Placeholder Convention. The subagent will not offer the manual fallback itself, since it is not in the conversation with the advisor, so the skill tells Claude, acting as the main agent, to make that offer.